**One house guide, four assistants**

A coworking chain has separate agents for tours, billing questions, room bookings and events. All four rely on the same house guide. The developer drafted a script that would edit every agent's Terraform definition whenever the guide changed.

The script isn't needed. Publish the guide as a skill, a folder of files managed by the `anthropic_skill` resource of the Anthropic Terraform provider. Then list the skill in the `skills` argument of each `anthropic_beta_agent` and leave out `version`. An agent that lists a skill with no `version` uses the skill's latest version.

Each apply that changes a file in the skill publishes a new version, and `latest_version_id` shows which one is newest. An omitted `version` works differently on an `anthropic_beta_deployment`, which stays on its agent version when the agent gets a new one.